**A stop reason for an exceeded context window in the Python SDK**

Python code that branches on why a Claude response stopped gained one more value to handle in July 2026, a value naming the case of the model's context window being exceeded. The Anthropic Python SDK introduced it on 2026-07-23 in version 0.119.0, and it is spelled `model_context_window_exceeded`.